A general counsel remembers an employment claim that wrapped up quietly and tries to close it, but the identifier he gives does not match anything recorded.

The matter-close skill in the litigation-legal plugin of Anthropic's claude-for-legal repository has a conflicts gate for this, which it marks as unbypassable. Before closing, it tells Claude to check `_log.yaml`, the matter log, for the slug, the matter's short identifier. If the slug is absent, Claude is to refuse.

The refusal begins "I don't see [matter slug] in the matter log." It explains that there are two possibilities: the slug is wrong, or the matter was never intaken through `/litigation-legal:matter-intake`. The advice is to check the slug first. If the matter truly never went through intake, there is no row to update and no file structure to close.